# Worked example: a skill-focused plugin that Claude Code does not pick up

A developer builds a Claude Code plugin that supplies only skills. Of the three common layouts in Anthropic's plugin-structure skill (plugin-dev plugin, claude-plugins-official repository), this is the skill-focused one; the others are minimal and full-featured, and every one of them has its manifest at `.claude-plugin/plugin.json`. The developer's files are:

```
my-plugin/.claude-plugin/plugin.json
my-plugin/.claude-plugin/skills/skill-one/SKILL.md
my-plugin/.claude-plugin/skills/skill-two/README.md
```

**First fault: location.** The checklist for failed auto-discovery, the process by which Claude Code finds components, begins by confirming that directories are at the plugin root and not in `.claude-plugin/`. Here `skills/` is nested wrongly and has to move up one level.

**Second fault: file name.** The checklist for a component that is not loading says a skill needs `SKILL.md`, not `README.md` or another name. The second skill's file is renamed.

The result matches the skill-focused pattern, with one subdirectory per skill and a `SKILL.md` in each:

```
my-plugin/.claude-plugin/plugin.json
my-plugin/skills/skill-one/SKILL.md
my-plugin/skills/skill-two/SKILL.md
```

**Remaining checks.** From the loading checklist, the developer verifies that each file has the right directory and extension, checks the YAML frontmatter syntax (a check that also applies to commands and agents), and confirms in Claude Code settings that the plugin is enabled. From the auto-discovery checklist, the developer checks that names are kebab-case with correct extensions, verifies any custom paths in the manifest, and restarts Claude Code so that it reloads the plugin configuration.